**What if the agent ignores the reminder?**

An agent on the Claude API may remain silent even after the application has asked it for a progress update. The application should then try no more than two or three times in total and stop. Repetition carries a risk on Claude Sonnet 5.5, which can interpret text that shows up often after tool results as a prompt injection. That position is exactly where these reminders sit: they are turn-scoped system messages, a beta feature, appended after the `tool_result` blocks. Anthropic's Python example enforces the cap with the constant `MAX_REMINDERS = 3`.